**What has to be linked on each cloud for approved customers' ZDR?**

*Chatty asker:* We run Claude on all three clouds, lucky us. Our end customers apply to Anthropic for zero data retention (ZDR), and someone mentioned "linking." Is that one procedure everywhere, and can we reverse it from our side?

*Expert:* It differs by platform. For Claude Models on Google Cloud (Google managed), you need linked Google Cloud projects. For Amazon Bedrock, you need linked AWS accounts. You can't unlink either kind yourself, so confirm which projects and accounts to link before you do it. For Microsoft Foundry, ask your Anthropic account team to link your Foundry organization. Talk to that team before accepting the Platform Zero Data Retention terms, since they might need to set up access first.